`usage.iterations` holds the itemized tokens of server-side steps that run during a Claude API request, with compaction as one example of such a step. For a request of that kind, accurate accounting means adding up the iterations. The top-level counts in `usage`, read alone, are not the figure to rely on. A cost profile built from logged `response.usage` data should use this breakdown wherever the response carries it.